Fatima teaches a coding workshop and wants to show students a tool that was largely made by an AI assistant. A student asks whether the tool itself sends anything to a language model while it runs.

Blast Radius, a Claude Code mod that holds risky shell commands, makes a clear case. It was built with Claude in Claude Code, and it began as one of ten mod ideas that Claude wrote. The build prompt picked it and two others by number:

> implement 1,2,7. give me zips for them. test them in claude code and get me screenshots of what they look like when used.

Its test runs and screenshots used Claude Sonnet 5. The answer for the student is no: the mod itself doesn't call a model. The build transcript isn't shared, since the build ran in an internal workspace.